**Q: When I send a Claude Code agent to the background, its permission mode goes back to default, doesn't it?**

A: Not since Claude Code 2.1.141. Background agents launched via `/bg` or `←←` preserve the current permission mode instead of reverting to default. The same release handled leftovers too: empty idle background sessions left over from `←` are automatically retired by the daemon after 5 minutes.

Bedrock users got an authentication fix in 2.1.141 as well. `awsCredentialExport` always runs when it is configured, where previously it was skipped if ambient AWS credentials resolved. That change fixed auth for cross-account access.